**Reading a request log: what a web-research loop sent, and what it should have sent**

This log comes from a hand-written Python loop on the Claude API that uses web tools and does not declare the code execution tool. A response with `stop_reason: "pause_turn"` means that the server-side tool loop stopped at its iteration limit and awaits another request.

| Request | `container` sent | Paused responses in `messages` | Result |
|---|---|---|---|
| 1 | none | none | `pause_turn`, with container A |
| 2 | A | response 1 | `pause_turn`, no `container` |
| 3 | none | response 2 only | 400 |

Request 1 returned a container although the developer asked only for web tools. Their dynamic filtering uses code execution, which is where container A came from. Request 2 correctly passed A's `container.id` as `container`.

Request 3 has two separate faults.

The 400 comes from the history. The loop replaced response 1 with response 2 instead of keeping both. Response 2 opened with the result of a tool call made in response 1, and the API rejects a conversation in which that call is absent. Every paused response stays in `messages`.

The second fault would have surfaced once the first was fixed. The loop overwrote its stored ID with nothing when response 2 carried no `container`. A response without one leaves the stored ID valid: the last ID received goes on every later request. Omitting it moves the resumed turn into a new container, without the files written before the pause.

The corrected request 3 sends both paused responses and `container=<A's id>`. An agent that uses Skills wraps the same ID in an object: `container={"id": <id>, "skills": [...]}`.